A team checking its help-center articles against the product's code wants each parallel worker to return checked results, with no long story of what it tried.

The Python orchestration-mode example for the Claude API gives each subagent, meaning one worker loop in a parallel fan-out, a dedicated system prompt for this purpose:

```python
subagent_system = (
    "You are one agent in a larger parallel fan-out, assigned a single subtask. "
    "Investigate it directly, using bash to check facts rather than guessing, and finish "
    "by calling report_findings exactly once. Return findings, not narration."
)
```

The prompt places the model as one agent among many with a single assignment, tells it to confirm facts through the bash tool, asks for findings in place of narration, and names one `report_findings` call as the finish. That custom tool takes a `summary` and a `findings` array whose items carry `claim`, `evidence` and `severity`. The string is passed as `system=subagent_system` on each subagent request.